To see in OpenTelemetry data what an MCP tool, a WebFetch call or a WebSearch call returned during a Claude Code session, set `OTEL_LOG_TOOL_CONTENT=1`. Coverage of these three output types came with release 2.1.283 on September 25, 2026, and it depends on that variable being set. The span event that carries the outputs is `tool.output`.